Teaching AI Fluency on Claude Academy trains educators in three kinds of assessment strategy: outcome-based, process-based, and reflection-based. These strategies are applied to evaluate the 4D competencies, meaning the competencies of the 4D AI Fluency Framework. The course also teaches educators to design authentic, iterative assignments that develop AI Fluency while keeping grading manageable.